A new hire, Leila, checks her claude.ai settings in her first week and sees that the most automatic choice for pull request help already appears selected. Yet in one of her team's repositories, nothing starts on her pull requests until someone asks.

The setting belongs to PR Steward, the Claude Code agent that works on the GitHub pull requests you open. Before a person chooses an option, the page at **PR Steward** in **Settings > Code** shows **Act on its own** as selected. That display doesn't describe what is in effect. Until Leila makes a choice, PR Steward follows each repository's own setting.

To get the behavior of **Act on its own**, which starts on each eligible pull request even in repositories that an Owner or Claude Ship admin set to **Manual**, Leila has to choose that option herself. Doing so requires a connected GitHub account.